**Seeing where Claude Code's telemetry goes under console management**

A developer or administrator who wants to see which OpenTelemetry collector receives telemetry from Claude Code sessions, and what content those sessions send, can run `/status` in Claude Code. When the organization has entered a value in the Enterprise Admin Console's **OTLP endpoint** field, the output gives the collector's host with the label `(set by your organization)`, along with the content being sent. Both details are in the **Telemetry** row.